The line between deprecated and rejected for fixed thinking budgets falls just after the 4.6 models. Claude Opus 4.6 and Sonnet 4.6 treat a fixed budget as deprecated. Opus 4.7+, Sonnet 5+, and Fable and Mythos 5/5.1/5.2 have removed it and answer with a 400. The replacement on every one of them is adaptive thinking, where the model chooses its amount of thinking dynamically. The Anthropic C# SDK expression affected by this is `new ThinkingConfigEnabled { BudgetTokens = N }`.